Restarting the server is the last step of email setup on self-hosted Claude Managed Agents. After you add the `mail` settings and, if the SMTP server needs one, the `CMA_MAIL__PASSWORD` variable, the restart applies them. It has a side effect on risk detection, the feature that runs a daily check for high-risk sessions: a restart fails a check that is running.